**I pointed the MCP Inspector at a protected server and the first response was a 401. Did I misconfigure something? How is it supposed to find the login endpoints?**

That `401` is the expected first step of the MCP Inspector's OAuth flow. The Inspector connects to the server URL, and the server refuses. If the refusal includes a `WWW-Authenticate` header, that header gives the protected-resource metadata URL in `resource_metadata`, and it may also list the scopes the request requires. The scopes are optional, so not every challenge has them. Next comes discovery: the Inspector downloads the protected-resource metadata and the authorization-server metadata, and from those it learns the endpoints to use and which grants are supported.